Creating a message goes to POST /v1/messages, and counting tokens goes to POST /v1/messages/count_tokens. The Anthropic Python SDK reaches each path from two namespaces, and the namespace decides the return type. Outside beta, the results are `Message` and `MessageTokensCount`. Inside the beta namespace, the results are `BetaMessage` and `BetaMessageTokensCount`, produced by `client.beta.messages.create` and `client.beta.messages.count_tokens`.

```python
client.messages.create(**params) -> Message
client.messages.count_tokens(**params) -> MessageTokensCount
client.beta.messages.create(**params) -> BetaMessage
client.beta.messages.count_tokens(**params) -> BetaMessageTokensCount
```